**Q: I want to try the Layers API in a Zoom App. I'm assuming zoomapps-texteditor-vuejs is the sample for that?**

No, that one is a text editor for Collaborate Mode. According to the list of official Zoom repositories in the partner-built Zoom plugin (part of Anthropic's knowledge-work-plugins repository), the Zoom Apps SDK sample for the Layers API is `zoomapps-customlayout-js`, described as "Immersive Mode / Layers API". The mode-specific samples line up like this:

- `zoomapps-texteditor-vuejs` is the Collaborate Mode text editor.
- `zoomapps-customlayout-js` covers Immersive Mode and the Layers API.
- `zoomapps-cameramode-vuejs` covers Camera Mode plus Immersive Mode.

The same group also has `zoomapps-serverless-vuejs`, which is about hosting rather than a mode: it shows a serverless Zoom App on Firebase.